**Q: Curious what's in the "product analytics" Claude Desktop sends in a third-party deployment. Is it just anonymous click counts? And how do we opt out?**

It's more than click counts. In Claude Desktop on third-party (3P), product analytics carry feature adoption, session counts, and UI interactions. They also carry Claude Code usage telemetry, which includes names such as those of skills and plugins, and the answer to the question the app asks a new user. No prompt or response content is included.

To opt out, set `disableNonessentialTelemetry` to `true` in managed configuration. Crash, error, and performance reporting is a separate category that this key doesn't cover; `disableEssentialTelemetry` controls it.